Company values can take concrete form in the way a system is built, according to the framing of one Code with Claude talk. The system it examined was an unconventionally built agentic research assistant, and the talk treated that assistant's architectural choices as concrete instantiations of company values. Those choices included writing plans in a custom domain-specific language (DSL) and leaving concrete tasks to a "quiver" of models. The session is titled "Making agentic workflows trustworthy and verifiable with a custom DSL".